An API key can override your subscription login in Claude Code, so the credential that reaches the API may be the key rather than the login. If that key was issued by an organization that is now disabled, the API refuses the request, regardless of your subscription being active. Locating the key and replacing it is the remedy. Claude Code reports this situation with the error "This organization has been disabled".